A supervising professor in a criminal defense clinic meets weekly with her students, and each reports that things are fine. She suspects that slow problems, spread over weeks, never come up because no single event seems worth mentioning.

The `/client-comms-log` skill in Anthropic's legal-clinic plugin (Claude for Law School Clinics) lists supervision visibility among its reasons for keeping a client communications log. Its example: "Five unreturned voicemails over six weeks is a pattern." According to the skill, the log makes visible the patterns that individual students might not flag on their own. Because every contact on a case goes into one dated record with its direction and medium, five voicemails without a reply can be seen together, and the professor can read them as a sequence without waiting for a student to raise it.